The `matter-workspace` skill is part of the litigation-legal plugin, also titled the Litigation Counsel plugin, in Anthropic's GitHub repository anthropics/claude-for-legal. Its file is `litigation-legal/skills/matter-workspace/SKILL.md`. The skill manages matter workspaces for practices that serve multiple clients, where a workspace holds the context of one client or engagement. Its description lists five actions: create, list, switch, close, or detach the active matter.